Sometimes the default browser fails to open when a user starts signing in to the Claude for Microsoft 365 add-in, which Claude for Government offers in early access. Normally the **Log in** button displays a short code in the Claude pane and launches the Claude for Government sign-in page in that browser. When only the code appears, the fallback sits directly beneath it: **Continue in browser**.